An urgent call interrupts a business lead halfway through configuring the product-legal plugin from Anthropic's claude-for-legal repository. She can say "pause," "stop" or "let me come back to this," and the cold-start-interview skill has Claude save her progress. It writes a partial configuration to `~/.claude/plugins/config/claude-for-legal/product-legal/CLAUDE.md` with this comment at the top:

```
<!-- SETUP PAUSED AT: [section name] — run /product-legal:cold-start-interview to resume -->
```

Unanswered fields get `[PENDING]` markers, which are distinct from `[PLACEHOLDER]` markers.

When she runs `/product-legal:cold-start-interview` again and it finds the paused config, Claude greets her: "Welcome back. You paused at [section]. Your earlier answers are saved. Pick up where we left off, or start over?" Questions she already answered are not asked again.